Within 1 to 3 minutes of a merchant creating or editing store content, a new Claude translation is triggered, and nobody has to start it by hand. Real-time monitoring of each Shopify store detects the change. Job priority is managed by Cloud Tasks, while the pipeline itself runs on Google's Cloud Run. This is the update process of Reversia, the Paris-based e-commerce translation platform.